**Long answers time out, short ones don't**

*I gave the Anthropic TypeScript SDK a tight `timeout`, thinking it only guards against an unreachable server. Now non-streaming calls that ask Claude for lengthy reports keep failing. Why would output length matter?*

For a non-streaming request, the Claude API sends the response headers only when the response is complete. The `timeout` clock therefore runs for the whole time that Claude takes to respond, and it also covers reading the response body. A long report can use up a limit that a short reply never approaches.

Raise `timeout` (milliseconds per attempt; setting it also disables the SDK's long-request check), or stream with `client.messages.stream()` and `finalMessage()`. For a streaming request, `timeout` limits only the wait for the response headers.